Claude Duet, Anthropic's proactive agent, lets a user take control of its browser, a feature added after the October 2026 research preview launch. While the user works in the browser, Claude doesn't see the page. Once the user hands control back, Claude may be able to see what is on the page at that point. Anthropic warns that this includes anything left in a form.